Reading messages in Zoom Team Chat involves two granular OAuth scopes, according to the Zoom plugin in `anthropics/knowledge-work-plugins`. A list of a user's chat messages takes `team_chat:read:list_user_messages`, while fetching a single message, forwarded or not, takes `team_chat:read:user_message`. Changing messages follows the action in the scope name: sending is `team_chat:write:user_message`, editing is `team_chat:update:user_message` and removing is `team_chat:delete:user_message`. All five names also exist with `:admin` at the end.